**Memory tab (Claude Tag Activity page)**

The **Memory** tab shows Claude Tag's memory files for each scope, where a scope is a workspace or a channel. Opening a scope's files lets you read what Claude has saved for that workspace or channel. Owners can also edit or delete entries there. The tab is part of the Activity page in admin settings, which opens for Owners of the Claude organization at `claude.ai/admin-settings/claude-tag/audit`.